**Putting a cost estimate on the Usage page**

To let people see roughly what their usage costs, Claude Desktop on 3P (third-party) can display a USD estimate on its Usage page. Left unadjusted, the figure is based on Anthropic list price. An administrator can scale it with `inferenceModelPricingMultiplier` or supply per-model rates with `inferenceModelPricing`, but neither has any effect until the estimate itself is switched on. The switch is the boolean `inferenceModelPricingEnabled` ("Show estimated cost"), supported since version 1.37937.0.

```json
{
  "inferenceModelPricingEnabled": true,
  "inferenceModelPricingMultiplier": 0.85
}
```